**Q: The runway on our Claude for Government credit panel says "until your credits expire" instead of giving a day count. I figured runway was just my org's balance divided by my org's spending. What does it mean?**

That wording means your remaining credits will expire before you spend them all.

The runway on the **Analytics** page's credit panel (**Self-managed tiers** view) is also calculated more broadly than you assumed. It uses the account's 7-day pace, which is the average daily spend of all the account's active organizations combined over the trailing 7 days. The estimate tells you roughly how many days of credits remain at that pace, and it takes into account any upcoming expiry that the panel shows.